Consider a first request in which Claude's script calls a sales tool and writes the output to a file, followed by a second request that builds on that work. The follow-up benefits from the state the first one left behind. With programmatic tool calling on the Claude API (code execution tool `code_execution_20260120` or later, on a supported model such as Claude Opus 5.5), state between related requests is maintained by container reuse.